**How often a healthy metric crosses its bands by chance**

A steady metric read hourly produces 720 readings a month. Assuming a bell curve, noise alone puts about four a day more than one standard deviation (σ) above the mean, roughly one reading in six. About 16 a month (one in 44) pass 2σ, and about one a month (one in 740) passes 3σ. Claude Academy's AI-native SDLC playbook shapes its response tiers around these rates. The lowest, 1σ, does nothing but log. Even the highest, 3σ, restricts Claude to gated routes, because noise alone would trip it about monthly.